Claude Tag's spend limit heads-ups are Slack messages that Claude posts when the organization's usage passes 75% of the monthly spend limit and again at 90%. A channel that has its own per-channel limit gets the same two heads-ups for that limit. Each threshold posts at most once per month for the organization's limit, and at most once per month for each channel's limit. After a limit is raised, the heads-ups can post again on the way to the new limit.